A geology lab's core-sample summarizer runs on AWS, and a sister team runs one on Google Cloud. A shared script must attribute flagged messages to callers, and its first draft trusts the session name found in an ARN.

The beta Safety Cases API returns messages listed in a Safety Case, the record Anthropic sends for review. On both clouds, the sender in `actor` is a `federated_actor`, with different fields.

On Claude Platform on AWS, `provider.signed_principal` holds the IAM principal's ARN, which AWS signs. `subject` holds the caller's identifier, and when that is a role session's ARN, the caller might have chosen the session name. The script should therefore lean on `provider.signed_principal`.

On Claude Models on Google Cloud (Anthropic managed), `subject` is the caller's identifier and `provider.project_number` is the project's number. To find the person who wrote the prompt, either team uses its own logs.